A network engineer preparing a new log collector has pointed it at `api.anthropic.com` out of habit. For the Claude for Government Compliance API, which serves administrative audit events, that is the wrong host. The API is served from the Claude for Government service hostname, the same host used to reach the admin portal. It is the domain name in the address of the organization admin portal, and an Anthropic representative can confirm it.

```http
GET https://<claude-for-government-host>/gateway-api/v1/compliance/activities?limit=500
x-api-key: <your-compliance-api-key>
```

One network condition carries over as well. If the agency's network enforces a tenant restriction, the same restriction applies to Compliance API requests, so the engineer should account for it when setting up the collector.